**Q: How do I give one streaming call its own timeout in the Claude API PHP SDK? Passing a Guzzle client as `'transporter'` on `createStream()` changed nothing.**

`createStream()` ignores a per-request `'transporter'`. The key to use in that call's `requestOptions:` is `'streamingTransporter'`, which holds the HTTP client for streaming:

```php
use GuzzleHttp\Client as GuzzleClient;

$requestOptions = [
    'streamingTransporter' => new GuzzleClient(['timeout' => 5.0, 'stream' => true]),
];
```

Pass that array as `requestOptions: $requestOptions` on `createStream()`. Keep `'stream' => true` in the Guzzle options. With it, the 5.0 seconds limit the wait for the response to begin. Without it, two things go wrong: you receive nothing until the entire response has arrived, and the timeout applies to the whole stream.